**Why would it matter which release archive I run `helm upgrade` from? It's only a config change to self-hosted Claude Managed Agents, and a chart is a chart.**

The chart decides which server image runs. Unless your values set `image.tag` or `image.reference`, it deploys the image of its own release. Run it from a newer archive, and your config change can become a version upgrade of both the servers and the database, without the backup that a proper upgrade calls for.

Use the archive of the release that is installed, and run this from its top directory:

```bash
helm upgrade cma-server kubernetes/server/chart --namespace cma-server --wait
```

Add every values file and `--set` value that your servers use now, since Helm can drop what you omit. Then restart the servers and check the rollout.